**Drafting a "please reconnect your Claude account" email for 401s. Good idea?**

*Product manager here. When a customer's linked billing token gets `authentication_error`, I'd like to prompt them automatically.*

Hold that email until your code has tried the quieter fixes. A 401 `authentication_error` on a customer's access token means that the token expired, was replaced by a refresh, or was revoked. Send the Claude API request again with the customer's newest access token, or refresh the OAuth tokens.

Linking again is called for in only three situations:

1. The customer's user profile shows as **Unlinked**.
2. You hold no refresh token for them.
3. The refresh returns `invalid_grant`.

Trigger the email on those conditions and not on the 401 itself. Linked billing is in beta, so this behavior can change.